A developer building a database migration agent notices that its fast, inexpensive model handles individual file edits well but sometimes picks a poor order of operations at the start. She has begun sketching a homemade loop that stops the agent, sends the history to a stronger model and pastes the reply back in.

Claude Platform offers this pattern as the advisor tool, which is in beta and needs the header `advisor-tool-2026-03-01`. Two models take part. The executor model is the faster, lower-cost one that does the work. The advisor model has higher intelligence and is consulted mid-generation for strategic guidance. It reads the conversation and produces a plan or a course correction, and the executor then carries on with the task.

In the Messages API she adds this entry to `tools`, with `claude-sonnet-5` as the request's executor:

```python
{"type": "advisor_20260301", "name": "advisor", "model": "claude-opus-5-6"}
```